**Routing workflow: defining the categories**

A routing workflow sorts user input into a category and sends it to a matching pipeline, so building one with Claude begins with deciding what the categories are. The developer lists the different types of content that the application might need to handle. For a tool that generates video scripts, a possible set is:

- Entertainment
- Educational
- Comedy
- Personal vlog
- Reviews
- Storytelling

These six are an example for video scripts, not a required list.